**New here. I want Claude Code to always write TypeScript in a session, but I don't want to wipe out its built-in instructions. What's the way to do that?**

Append to the system prompt. The `--append-system-prompt` flag places your text at the end of Claude Code's default system prompt, so the built-in instructions stay and yours follow them:

```bash
claude --append-system-prompt "Always use TypeScript"
```

If your rules live in a file, `--append-system-prompt-file` loads the text from there and appends it to the default prompt in the same way:

```bash
claude --append-system-prompt-file ./extra-rules.txt
```

The inline flag is handy for a sentence like your TypeScript rule, and the file flag lets you keep a longer list of rules out of the command line.